After writing his first rule, Kwame, a mobile developer, has two practical questions: where should the file be saved, and how does he keep it out of his commits?

The hookify plugin in anthropics/claude-plugins-official stores each rule as a markdown file holding a pattern to watch for and a message to show. According to its writing-hookify-rules skill, all rules live in the `.claude/` directory, and each is named `.claude/hookify.{descriptive-name}.local.md`, with the braces replaced by a name that describes the rule. Kwame's rule about debug output becomes:

```
.claude/hookify.console-log.local.md
```

On version control, the skill says to add this line to `.gitignore`:

```
.claude/*.local.md
```

Every rule file ends in `.local.md`, so that one entry covers the rule Kwame has now and any that he adds to the directory later.